**Q: One of our Claude Tag channels has piled up odd settings. How do I start fresh without losing its sessions and memory?**

Reset the channel by clearing its settings. With the Claude Tag API (beta, Claude Enterprise only), the steps are:

1. Clear each setting except a reply mode, which can't be cleared.
2. If the request returns `runner_pool_restricted`, resend it without the environment setting.
3. To also remove the channel's own Claude Tag Bundle attachments, detach each Bundle.

The reset keeps the Slack channel's sessions and memory. Afterward, the channel inherits whether Claude is on, so check the inherited value. Get Slack Channel without `include_inherited` returns stored values only, which makes an inherited setting appear as `null` in the JSON.